**Design note: architecture topics in "Building with the Claude API"**

A team building an automation system on the Claude API has to decide how steps are coordinated, how Claude reaches outside capabilities, and whether an existing Anthropic app already does part of the job. The Claude Academy course "Building with the Claude API" (retiring soon) addresses each decision.

**Coordination.** The course teaches the design of both deterministic workflows and flexible agent systems. Its "Agents and workflows" part presents architecture patterns for autonomous AI systems. Parallel execution, also called parallelization, runs operations side by side. Operation chaining runs them in sequence. Conditional routing directs work along different paths depending on a condition. Effective debugging strategies are taught alongside these patterns.

**Outside capabilities.** Tool use is the Claude capability for extending functionality, and the course covers two forms of it: custom tools and web search. For standardized tool and resource integration, the course turns to the Model Context Protocol (MCP), which it presents as the protocol for building modular AI applications. In the "Model Context Protocol" part, learners define custom tools and resources, implement MCP servers and MCP clients, and handle the full integration lifecycle.

**Existing apps.** The part "Anthropic apps - Claude Code and computer use" shows two Anthropic tools with different jobs. Claude Code accelerates development workflows and handles automated development tasks. Computer Use automates UI interactions. A need about software development points to the first, and a need about operating a user interface points to the second. MCP integration patterns appear in this part too, so the protocol is taught in more than one place.